**`RawDataType` in the Zoom Meeting SDK**

`RawDataType` is the Zoom Meeting SDK enum that names the kind of raw frames a renderer receives. As shown in the Windows guide of the partner-built Zoom plugin (anthropics/knowledge-work-plugins), it contains two values. `RAW_DATA_TYPE_VIDEO`, explicitly set to 0, stands for video frames, and `RAW_DATA_TYPE_SHARE` stands for screen share frames.

```cpp
enum RawDataType {
    RAW_DATA_TYPE_VIDEO = 0,  // Video frames
    RAW_DATA_TYPE_SHARE       // Screen share frames
};
```